**We just changed our Claude Code runner image. How do I know it works before it goes to production, short of clicking around by hand?**

Drive a full session from a script against a test environment. In Claude Code self-hosted environments (public beta, Team and Enterprise plans), cloud sessions run on a runner image you maintain, and a CI smoke test for that image has four steps:

1. Create a session on the test environment.
2. Read Claude's reply.
3. Send a follow-up message.
4. Read the reply to the follow-up.

Running this loop verifies your runner image, git access, and any custom tools. Do it before you promote the change and roll the new image out to your production environment.